An online-learning company runs its tutoring agents on a self-hosted Claude Managed Agents server in a Kubernetes cluster. The team wants the server to reach HashiCorp Vault using the service account it already runs as, with no Vault token copied around by hand.

The `kubernetes` login method does this when `secret_store.type` is `hashicorp_vault`. Its one required setting is `secret_store.kubernetes.role` (`CMA_SECRET_STORE__KUBERNETES__ROLE`), the Vault role that the server logs in as. Bind that role to the server's service account.

```yaml
secret_store:
  type: hashicorp_vault
  prefix: tutoring/
  address: https://vault.example.com
  kubernetes:
    role: cma-server
```

Two further settings have defaults. `secret_store.kubernetes.mount_path`, where Vault mounts this login method, defaults to `kubernetes`. `secret_store.kubernetes.service_account_token_file` is the path of the token that the server presents at each login, by default `/var/run/secrets/kubernetes.io/serviceaccount/token`. The server takes exactly one login method, so `token_file` and `approle` stay unset.